A backend developer at a recipe site has two drafts of a prompt that extracts ingredient lists, and two candidate models. His current method is to paste in a few recipes, skim the answers and go with his impression. He also has no plan for noticing if quality slips once the feature is live.

The Claude Academy course "Introduction to Evals" is aimed at both problems. An eval is a test on your own cases that gives you a number to decide from. The course's stated outcome has two parts: learners leave able to choose a model and prompt from evidence, and able to keep checking after launch. He fits its audience, since he has a working prompt and no graded eval. He would follow how a fictional consultancy, Meridian, built and ran an eval for one prompt, then build his own the same way.